**New MCP tools in a conversation already under way**

A conversation that is in progress can still gain the latest tools from a Model Context Protocol (MCP) server, and the LLM in that conversation can adjust to new functionality once the server makes it available. The AI application achieves this by updating its record of tools when the server reports that its tool list changed. That action is refreshing the tool registry on a tool-change notification. Under protocol version 2026-07-28 the client must have subscribed with `"toolsListChanged": true`, and delivery is not guaranteed.